A team tuning a recipe-suggestion app sees a new prompt score slightly higher than the original on a small test set. In their spreadsheet, someone colors doubtful numbers grey by hand so that nobody celebrates a fluke.

The hillclimb eval report does this marking itself. In the hillclimb state schema (v2), a `SplitScore` has one required field, the number `score`. Its optional fields are `ci_lo` and `ci_hi` for the confidence interval bounds, the count `n`, and `significant`. That last field is a boolean measured against the baseline variant. When it is false, the report greys the score out and badges it "within noise".

A doubtful result for the recipe prompt could be recorded this way:

```json
{"score": 0.74, "ci_lo": 0.62, "ci_hi": 0.86, "n": 50, "significant": false}
```

A bare `{"score": 0.74}` is also valid, since the other four fields are optional.